**What the Microsoft 365 connector asks for at sign-in**

Without further configuration, the bundled Microsoft 365 server in Claude Desktop on 3P (third-party) signs users in with Desktop's default set of read scopes. An administrator who wants to decide what the server is permitted to request at sign-in fills in a string on the `managedMcpServers` entry whose `server` is `microsoft365`. That string attribute is named `scope`.